Claude for Apple Watch, Anthropic's app for voice conversations with Claude from the wrist, is set up in two steps. First, the user updates the Claude app on their iPhone. Second, the user opens Claude on the watch. Anthropic's instructions attach a condition to the second step: the iPhone should be nearby when Claude is opened on the watch.